A bakery's PHP ordering site converts customers' cake requests into JSON order sheets with Claude. One response is nearly blank, and the log says `stop_reason: "max_tokens"`. The developer suspects a bug, since so little text could hardly have used up the allowance.

This is documented behavior for structured outputs, the Claude API feature that shapes output to a JSON schema. A response cut off with `stop_reason: "max_tokens"` can stop before it reaches the limit. Its output might be short, empty or incomplete, and it might not match the schema, so the site shouldn't parse it.

The fix is to retry with a higher limit, about twice the expected output including thinking. The name depends on the SDK language: `maxTokens` in PHP and Java, `MaxTokens` in C# and Go, and `max_tokens` otherwise. The bakery site raises `maxTokens`.